A volunteer coordinator at an animal shelter has a blank sign-up sheet in PDF form, with boxes for names and shifts, and wants it completed by software instead of by hand. He wonders what the `pdf` skill in the research-agent demo of the anthropics/claude-agent-sdk-demos repository recommends.

The skill's quick reference table names pdf-lib or pypdf as the best tools for filling PDF forms. pdf-lib is a JavaScript library and pypdf is a Python library. The table's code column for this task holds no snippet and says only "See forms.md". That file, part of the same skill, carries the form-filling steps, and the skill's main guide tells Claude: "If you need to fill out a PDF form, follow the instructions in forms.md". The coordinator should therefore open forms.md to see the procedure Claude is directed to follow.